**Decision guide: replace or clear the default Claude Code managed settings**

An administrator of a Claude Enterprise organization who manages the RBAC group default Claude Code managed settings uses one endpoint for both tasks: `POST /v1/organizations/claude_code/managed_settings/rbac_group_default`. It is part of the Claude Code Managed Settings API, which is in beta and is offered to Claude Enterprise organizations only. What the call does depends on the value of the `settings` body parameter.

**You want defaults to exist, either for the first time or with new contents.** Send `settings` as a JSON object of Claude Code managed settings. This object is treated as the entire document and overwrites any document already stored, so it must contain everything the defaults should include.

**You want no default settings at all.** Send `null`:

```json
{"settings": null}
```

This clears the RBAC group default settings.

**Your document is large.** Check its size before sending. The limit is 1 MiB, and the measurement is taken on compact JSON in which non-ASCII characters are written as Unicode escapes. A pretty-printed file on disk or a file holding raw non-ASCII text may therefore not show the size that counts.

Setting, replacing and clearing are the three outcomes this endpoint provides. Each request needs the header `anthropic-beta: ce-claude-code-managed-settings-2026-10-06`.